Within Inference hooks, file checks (in beta for Claude Enterprise organizations) pass the details of a file that a member uploads on claude.ai to the organization's AI security server. That server can allow the upload or deny it before the file is stored or reaches Claude. Coverage is partial: only some claude.ai uploads are checked, and the feature doesn't reach every Claude product or every way that content gets to Claude. It isn't a hard boundary, since a member who sets out to get around the check can do so.